Eliminating wait time and significantly raising throughput are the two benefits that Anthropic's customer story attributes to a parallel workflow at the financial operations company Ramp. In that workflow, developers give separate tasks to several AI sessions, all of which operate simultaneously on one shared codebase. Those sessions are instances of Claude Code running side by side.